Code review automation and complex refactoring mark the range of Claude Code use cases covered in one on-demand webinar about professional development workflows. The same session demonstrates, live, the solutions Sentry built and the way they use Claude together with Model Context Protocol, or MCP. Both parts belong to the claude.com webinar titled "Building with MCP and Claude Code: Sentry's 0 to 1 Story."